A single query is not always the whole story of Claude usage. Code deployed to several regions on Claude Platform on AWS needs one read per region, summed afterward, because a request sees only that region's workspaces. An organization on a seat-based Claude Enterprise plan meets a different boundary: its usage report and its cost report both reflect nothing but usage credits. These are coverage caveats of the Usage and Cost Analytics API, whose `/usage` and `/cost` endpoints supply measured token and dollar profiles.